Some app-behavior keys in a Claude Desktop managed profile cause the app to ignore other sources' values for related keys too. Ten of them pull in no other key, so in version 18.19841.0 or later only the key itself comes from the profile alone. They are `deploymentLogo`, `organizationAnnouncement`, `remoteFileDownloads`, `disableWslSessions`, `sshHostProgramsPreinstalled`, `updateViaUpdatesHost`, `installedUpdateEnforcementEnabled`, `claudeCodeProcessWrapperEnabled`, `builtinBrowserClientCertificateHosts` and `disableConfigDeprecationWarnings`.